Three practical problems come up when scientists work with AI: obtaining analysis help on sensitive data while keeping that data unshared, receiving answers whose code, assumptions and sources are visible for checking, and delegating an entire workflow with a test of whether the outcome is trustworthy. Solving these three is the set of learning goals for AI Fluency for Scientists, the beta course on Claude Academy.